Zoho Invoice in the Claude Marketplace

Among the plugins listed in the Claude marketplace on claude.com is Zoho Invoice, a listing that users can add to Claude. It is built around the Zoho Invoice MCP Server, which the listing also calls the Zoho Invoice MCP connector. The listing describes the server's purpose in one sentence: it "lets AI assistants manage invoices, payments, and billing data using natural language." In practice, this means the request is phrased in ordinary words, and the assistant works with the Zoho Invoice data through the connector.

The listing names five kinds of record that the connector handles: invoices, customers, estimates, expenses and payments. For these records it claims four kinds of action, namely creating, retrieving, updating and managing them. The scope therefore reaches past invoices alone to the customers, the estimates, the expenses and the payments that sit in the same billing data.

A further capability comes with a condition attached. According to the listing, the connector can automate invoicing and related financial operations, but only "with the required permissions." The automation claim should always be read together with that condition.

The connector offers its functions through tools, the named operations that it exposes to an assistant. Zoho Invoice's listing shows four of them, each prefixed with ZohoMCP_:

```
ZohoMCP_executeTool
ZohoMCP_getFeatures
ZohoMCP_getSchema
ZohoMCP_listTools
```